The patients a pulmonologist plans to enroll often have flare-ups of their illness with or without treatment. While designing her trial, she asks whether each flare-up must go through the usual reporting route.

The FDA clinical protocol template in Anthropic's clinical-trial-protocol skill has a place for this. Section 8.3.5 (Adverse Event Reporting) asks writers to list, as applicable, any disease-related events (DREs) that are common in the study population, for example expected events, and that will not be reported through the standard reporting process. Listing them is only part of the instruction, because the writer must also describe how these events will be recorded and monitored. If she decides that flare-ups qualify, she names them as DREs in Section 8.3.5 and writes out how the study will record and monitor them. The skill's output is preliminary and does not constitute FDA or IRB approval.